Before a call, Leila, who runs growth at a meal-kit company, has ten minutes to prepare for an AI-assisted look at her numbers. She would like to have answers ready for whatever she will be asked.

If she uses the metrics-review skill from the Product Management plugin in Anthropic's anthropics/knowledge-work-plugins repository, four questions come up while data is being gathered. The skill tells Claude to ask:

- which time period to review, such as last week, last month or last quarter
- which metrics to focus on, or whether to review the full product metrics suite
- whether there are specific targets or goals to compare against
- whether any known events might explain changes, such as launches, outages, marketing campaigns or seasonality

Leila notes down last quarter, retention, her team's goal and the spring discount campaign. Known events are used later, when the review explains why a metric likely moved.